"This organization has been disabled" is a Claude Code error that can show up even while your Claude subscription is active. It means the API rejected the request because the credential that Claude Code sent belongs to a disabled organization. That credential is not necessarily your subscription login: it can be an API key that overrides the login. In that case the fix is to find the API key and replace it.